An e-commerce analyst has just registered a luggage brand, got zero ads back, and needs to know whether the brand simply doesn't advertise or whether something broke. With the QuickDesign CLI (`@quickdesign/cli`), a successful `quickdesign spy add` that returns `ad_count: 0` can be checked by opening this address in a browser, with the brand's numeric Facebook page ID filled in:

```
https://www.facebook.com/ads/library/?active_status=active&view_all_page_id=<page_id>
```

An empty Ad Library page means the brand has no active ads, and the result can be accepted. If ads do appear there, the initial scrape partially failed, although the brand row in the Spy Brands library is otherwise correct. No `quickdesign spy refresh-ads` subcommand exists yet to retry the scrape, so the QuickDesign skill tells Claude to flag it to the user as a known follow-up.